Memory is the primitive that always-on agents rely on to maintain continuity across many disjointed runs, their brief periods of work. Anthropic's guide "Building always-on agents" says memory should have its own store. In Anthropic products such as Claude Code's auto memory and the Messages API's memory tool, it is implemented as a directory of files. For an always-on agent, those directories should map to durable storage, usually a database or an object store, so that memories outlive the worker, the service that starts runs.